**Q: Our internal plugin marketplace is served from a URL and authenticates with custom HTTP headers rather than a plain token. Can a third-party Claude Desktop deployment send those?**

Yes. Claude Desktop v2.9939.2 (2026-09-24) changed the third-party (3P) setting `allowedPluginMarketplaces` so that a `url` marketplace's `credentialHelper` can print a JSON object of HTTP headers. It is the same form that a managed MCP server's `headersHelper` prints. The app sends those headers on every request to that marketplace. The JSON form was added alongside the existing token and credential-line forms, so a `credentialHelper` that already prints one of those doesn't need rewriting.